`run_bash` executes shell commands for the bash tool in Anthropic's Python orchestration mode example for the Claude API (`claude-opus-5-6`), and returns an `(output, is_error)` pair. A timeout yields a "command timed out" message flagged as an error. A nonzero exit code is prefixed to the output as `(exit code N)` and also flagged. Empty output is replaced by `(no output)`. In these excerpts, `proc` is the finished subprocess:

```python
except subprocess.TimeoutExpired:
    return f"command timed out after {BASH_TIMEOUT_SECONDS}s", True
output = (proc.stdout + proc.stderr).strip() or "(no output)"
```

```python
if proc.returncode != 0:
    output = f"(exit code {proc.returncode})\n{output}"
return output, proc.returncode != 0
```